# Timeline of a tau2-bench Smoke Test

The setup guide for Anthropic's "Picking the Right Model" workshop has attendees verify their tau2-bench wiring before the session with one cheap task. tau2-bench is Sierra's agentic tool-use benchmark, in which an agent talks with a simulated user over multiple turns.

**Launch.** The command uses the same model for both roles:

```bash
tau2 run --domain airline --agent-llm anthropic/claude-haiku-4-5 --user-llm anthropic/claude-haiku-4-5 --num-tasks 1 --num-trials 1
```

The `anthropic/` prefix is there because the benchmark routes model calls through LiteLLM, which makes the address of a Claude model `anthropic/claude-<id>`.

**The next 1-2 minutes.** Agent and simulated user exchange turns, and the terminal may show nothing.

**Exit.** A clean exit together with a printed `Agent Performance Metrics` panel means success. The panel's `Average Reward` reads 0.0 or 1.0 according to which task was drawn, and both values are acceptable, since the test checks wiring. Failure means that the process errored out or that no metrics panel appeared.

**After exit.** Raw results sit in `data/simulations/<timestamp>_.../results.json`. Run `tau2 view` to browse them interactively, or parse the newest file with the guide's one-shot command:

```bash
python3 -c "import json,glob; p=sorted(glob.glob('data/simulations/*/results.json'))[-1]; d=json.load(open(p)); s=d['simulations'][0]; print('file:', p); print('reward:', s['reward_info']['reward']); print('termination:', s.get('termination_reason'))"
```

It prints the file path, the first simulation's reward from `reward_info.reward`, and its `termination_reason` if the entry has one.